When a user asks Claude about a site's average position, impressions, clicks or click-through rate (CTR) in organic Google Search, the matching skill is `google-search-console`. When the question concerns sessions, users, new users, engagement or conversions/key events for a website or app in Google Analytics 4, the matching skill is `google-analytics-4`. Both belong to the Claude marketplace plugin Windsor.ai for Web Analytics.